**Q: Evaluating OAuth client libraries for a Claude Platform OAuth integration. Which specs does the library need to cover?**

Six RFCs underpin Claude Platform OAuth, which is in beta:

- **RFC 6749 (OAuth 2.0):** the authorization code flow, the token endpoint, and error responses.
- **RFC 7636 (PKCE):** required with `S256` on every authorization request.
- **RFC 9126 (pushed authorization requests):** required for Linked billing.
- **RFC 9207 (issuer identification):** the `iss` parameter on each redirect to your app.
- **RFC 7009 (token revocation):** the revocation endpoint, which also takes connection and user profile IDs.
- **RFC 7523 (JWT client authentication):** used at the PAR, token, and revocation endpoints.

Check that the library lets you pass in a client assertion signed by your own identity provider, since your app doesn't sign it.